**`jobs.list` in BigQuery**

`jobs.list` is the BigQuery REST API method that lists a project's jobs, called as shown below with `{p}` as the project. The bigquery-api skill in claude-tag-plugins names eight parameters: `allUsers`, `maxResults`, `pageToken`, `projection`, `stateFilter`, `minCreationTime`, `maxCreationTime` and `parentJobId`. Two of them take a fixed set of values: `projection` is `minimal` or `full`, and `stateFilter` is `pending`, `running` or `done`.

```
GET /projects/{p}/jobs
```